**An error after clicking a Claude organization's invite link**

Holding the link is not enough to get into a Claude Team or Enterprise organization. After a person signs up or logs in, the domain of their email address is checked, and a mismatch produces an error instead of membership. Contacting the admin is the next step for anyone who thinks they were turned away by mistake. The check is made against the organization's allowed domains list, an existing security control that invite link joins respect.